Below-level students in kindergarten through grade 2 may have gaps in phonics or decoding. If no formative data exists to settle that, the lesson should carry comprehension scaffolds as concurrent supports, and the teacher should have read-aloud permission available as a teacher-side option. Claude also has to consider whether the foundational literacy flag of rule R3.5 is warranted. This K–2 guidance comes from rule R8 of the ELA reference file in `k12-lesson-differentiation`, one of the skills in Anthropic's anthropics/k12-teacher-skills repository.